**Q: If MCP adds a new message pattern someday, will my transport code need a rewrite?**

No. The Model Context Protocol (MCP) specification, revision 2026-07-28, states that transports carry new patterns without changes. The reason lies in how patterns are built. A message pattern is a way for a client and server to compose JSON-RPC messages into an interaction, and it is expressed entirely in terms of requests, responses, and notifications. A transport handles how those messages are framed and delivered, so a new pattern is another arrangement of messages it already carries.

Multi Round-Trip Requests illustrates the idea: it consists of a client request, an `InputRequiredResult` answer, a retried request with `inputResponses`, and a final response.